# True or false: self-hosted Claude Managed Agents on Kubernetes

**"Any Claude Console organization can use the self-hosted product right away."** False. Access is requested through the Anthropic account team. If your organization already has it, sign in to the Claude Console and switch to that organization.

**"The egress gateway's image can keep its old tag."** False. Each upgrade needs the image built and pushed under the tag that the new release's other images carry.

**"An outdated custom sandbox image can stop sessions from starting."** True. Sessions can also lack features. At every upgrade, check your Dockerfile against `kubernetes/sandbox/Dockerfile` in the new archive, rebuild, and push.

**"A missing `cma-filesync` image only breaks file copying."** False. Where the Files API copies files in and out of sandboxes, sandbox pods can't start without it. Build and push it from each new archive.

The last two statements concern clusters first installed at 0.15.0 or earlier, which used the name `cma-onprem` in place of `cma-server`.

**"With `earlierNames: true` in the server values file, swapping the prefix always gives the right name."** False. The swap works for the Deployment and Service (`cma-onprem`), the Jobs `cma-onprem-migrate` and `cma-onprem-environment-<name>`, and the Secrets `cma-onprem-db` (database password) and `cma-onprem-upstream` (inference provider credential). The Secret for the server API key and encryption key is `cma-onprem-server`, documented as `cma-server-keys`.

**"Gateway Service names are required with `earlierNames: false` too."** True. Each sandbox values file with `egress.mode: gateway` sets `egress.gateway.serverService` and `egress.gateway.serverEgressService`, or `helm upgrade` fails. The values are `cma-server` and `cma-server-egress` for `false`, and `cma-onprem` and `cma-onprem-egress` for `true`.